**How a moved scheduled task reaches local folders**

A moved scheduled task, meaning one that Claude Desktop relocated to run in the Claude Enterprise cloud, still works on the user's own folders. Every run gets to them through Claude Desktop on the user's computer, which must be open. Within the task's folders, a run can read files, change them, and run commands on them in the sandbox on that computer. Whatever file contents a run reads are sent to Anthropic.